**The `settings` parameter for choosing an output style (Python Claude Agent SDK)**

`settings` in `ClaudeAgentOptions` accepts a JSON string, and its `outputStyle` key selects the output style, meaning the markdown-defined way the agent writes for an audience. It has to be paired with `setting_sources=["project"]` so that the SDK loads the style file from `.claude/output-styles/`.

```python
from claude_agent_sdk import ClaudeAgentOptions, ClaudeSDKClient

MODEL = "claude-opus-5-5"

async with ClaudeSDKClient(
    options=ClaudeAgentOptions(
        model=MODEL,
        cwd="chief_of_staff_agent",
        settings='{"outputStyle": "executive"}',
        setting_sources=["project"],
    )
) as agent:
    await agent.query("Tell me in two sentences about your writing output style.")
    async for msg in agent.receive_response():
        print(msg)
```